**Is the status-line thinking display generally available yet? I want to know before I ship.**

No, it is in beta. The feature is called thinking titles: short status lines, streamed while Claude thinks, that say what it is working on. Only select models support it, among them `claude-opus-5-6`, `claude-sonnet-5-6` and `claude-haiku-5-5`.

Because of the beta status, each Messages API request that uses titles has to carry the beta header `thinking-display-titles-2026-12-01`. Sending it once is not enough, since it belongs on every such request. A request that sets `thinking.display` to `"titles"` and leaves the header out gets a 400 error.